Moving Anthropic's sample request for the beta Messages API from the Claude API to Amazon Bedrock changes one value in the body. The model `claude-opus-5-5` becomes `anthropic.claude-opus-5-5`, because Bedrock IDs take the `anthropic.` prefix, while `max_tokens`, `messages`, `stream`, `system`, `thinking` and `tools` stay the same. Authentication switches to AWS SigV4, and the destination changes from `https://api.anthropic.com/v1/messages` to the Bedrock endpoint, `https://bedrock-mantle.$AWS_REGION.api.aws/anthropic/v1/messages`.